**Coding agents and knowledge work: Eric Liu's view from Notion**

Eric Liu, a product manager at Notion, holds that "underneath, all agents are basically coding agents." He made the argument while discussing External Agents, the Notion feature built on Anthropic's Claude Managed Agents APIs. In his view, this shared foundation is unlocking many use cases that are not about coding.

His example is a presentation for marketing or sales. The person making it takes knowledge and generates an artifact, meaning a finished output such as a PDF or slides. Liu sees that synthesis of information into an artifact as roughly the same workflow that works well in coding, and he said Notion is seeing it move into the rest of knowledge work.

For coding in the literal sense, Liu singled out two parts of Claude Managed Agents. The first is the sandbox, which he called really important for anyone who wants coding use cases. The second is the GitHub endpoint, which he found really useful. Notion users can connect their GitHub, pull in their repositories through that connection and run the code.

He also said the model needs a supporting layer on top of it. An infrastructure layer for long-running tasks was essential to Notion, and he described its jobs as continuing to run tasks, managing memory and keeping outputs at high quality over time. Notion did not have to build that layer. Liu called this the best surprise, noting that all the skills and the different packages Notion needed were very easy to spin up.